`requested_role` and `requester_user_id` are optional fields on the `admin_request_resolved` activity, which the Claude Compliance API returns from `GET /v1/compliance/activities` when a request for admin action was approved or dismissed. `requested_role` holds the role the member asked for, when the request was for a role. `requester_user_id` identifies the member who filed the request and is unset for request types that no member account filed. Each field is a string or null.